# Choosing the Get Review Case Request for Your Platform

Get Review Case is the beta endpoint that reads one compliance review case, a record of an organization's messages that Anthropic flagged for the organization to review. The URL always ends in `/v1/compliance/review/cases/$CASE_ID`, but the host and the credentials depend on where you reach Claude.

**Calling the Claude API directly:** use `api.anthropic.com` and send the API key as a bearer token.

```bash
curl https://api.anthropic.com/v1/compliance/review/cases/$CASE_ID \
    -H 'anthropic-version: 2026-10-21' \
    -H "Authorization: Bearer $ANTHROPIC_API_KEY"
```

**Working on Claude Platform on AWS:** use the regional host, sign with curl's `--aws-sigv4` option and AWS credentials, and add the session token and workspace ID headers.

```bash
curl https://aws-external-anthropic.$AWS_REGION.api.aws/v1/compliance/review/cases/$CASE_ID \
    -H 'anthropic-version: 2026-10-21' \
    --aws-sigv4 "aws:amz:$AWS_REGION:aws-external-anthropic" \
    --user "$AWS_ACCESS_KEY_ID:$AWS_SECRET_ACCESS_KEY" \
    -H "x-amz-security-token: $AWS_SESSION_TOKEN" \
    -H "anthropic-workspace-id: $ANTHROPIC_AWS_WORKSPACE_ID"
```

**Working on Google Cloud (Anthropic managed):** use `claude.googleapis.com`, put the project in the path, and take the bearer token from `gcloud`.

```bash
curl https://claude.googleapis.com/v1/projects/$ANTHROPIC_GOOGLE_CLOUD_PROJECT/locations/global/claudeOrganization/invoke/v1/compliance/review/cases/$CASE_ID \
    -H 'anthropic-version: 2026-10-21' \
    -H "Authorization: Bearer $(gcloud auth application-default print-access-token)"
```

**How the three compare:** the direct request and the Google Cloud request both use `Authorization: Bearer`, with a different token in each. The AWS request is the only one of the three that carries a region and an `anthropic-workspace-id` header, and the Google Cloud URL uses the location `global`.

**What they share:** all three send `anthropic-version: 2026-10-21`. That header is an optional string on this endpoint. The other optional header, `anthropic-beta`, takes an array of AnthropicBeta values and appears in none of these commands.